**Q: New to this. Could someone show me a copy-paste terminal command for fetching one plugin from our Claude Enterprise org?**

Set two environment variables, `PLUGIN_ID` (the Plugin's ID, which starts with `plugin_`) and `ANTHROPIC_API_KEY`, then run:

```bash
curl https://api.anthropic.com/v1/organizations/plugins/$PLUGIN_ID \
    -H 'anthropic-version: 2026-10-21' \
    -H "Authorization: Bearer $ANTHROPIC_API_KEY"
```

This calls the Get Plugin endpoint of the Plugins API. Keep the `anthropic-version` line, because it is required when the `anthropic-beta: ce-plugins-2026-09-01` header is absent. Your key must be an Admin API key with `read:plugins` or `read:org_audit`, or a Compliance Access Key with `read:compliance_org_data` while the Compliance API is enabled. A key with no organization of its own must also pass the `organization_id` query parameter. Organizations with HIPAA readiness enabled can't use this API.